`more-gohighlevel-tools` is the skill in MakeBox's Lead Follow-Up for GoHighLevel plugin that works outside lead follow-up. It reads or changes any other part of GoHighLevel and shows everything MakeBox can do there. Its description says to use it when no other installed skill fits the request.